Which fields belong in an image block's `source` object depends on what the developer has in hand when calling Claude's Messages API:

| In hand | Fields to fill | Source `type` |
|---|---|---|
| Encoded image data for the request body | `media_type`, `data` | `"base64"` |
| Address of an online image | `url` | `"url"` |
| Identifier from a Files API upload | `file_id` | `"file"` |

Only the first row applies on Amazon Bedrock and on Claude Models on Google Cloud (Google managed). A complete block for the last row, in Python, where `uploaded_id` is the upload's identifier:

```python
{"type": "image", "source": {"type": "file", "file_id": uploaded_id}}
```